Mem's Claude integration offers seven tools for collections, the groups to which notes in the Mem AI notebook can be added. As shown on Mem's Claude Marketplace listing, the tools are `list_collections`, `create_collection`, `search_collections`, `get_collection`, `delete_collection`, `add_note_to_collection`, and `remove_note_from_collection`.